**Transcript stopped updating after I scrolled**

*I paged back through a Claude Managed Agents session in `ant beta:sessions connect` and the view froze. Also, the tool calls look summarized. How do I fix both?*

The pause is expected. Page Up and Page Down move through the transcript in the `ant` CLI's terminal view, and scrolling up pauses following. Press End to resume it.

For the fuller picture, press Ctrl+O. It shows or hides detail: tool inputs and results, token usage, and status events. To have that detail on from the start, connect with `--verbose` or its short form `-v`:

```bash
ant beta:sessions connect sesn_011CZkZAtmR3yMPDzynEDxu7 -v
```